An author of an interactive app over the Model Context Protocol (MCP) needs API references, authoring guidance, starter resources, and examples, while a host developer needs integration guidance. Both sides also have requirements to meet, with compatibility tests and app validation alongside them. Defining those conformance requirements for apps and hosts, and producing that documentation, is the job of the MCP Apps Working Group.